**The Clinical Trial Protocol skill: what it is and who it serves**

Claude for Healthcare, a plugin in the GitHub repository anthropics/healthcare, bundles several skills for healthcare work. One of them, kept at `skills/clinical-trial-protocol`, is a Claude Code skill that drafts clinical trial protocols for medical devices or drugs (phase 2 or 3). It bases those drafts on NIH/FDA guidelines and on research into similar trials.

Three groups are named as the skill's intended users: clinical researchers, regulatory affairs professionals and protocol writers. Their work may concern either kind of intervention, and the skill handles both. A device protocol follows the IDE (Investigational Device Exemption) pathway, a drug protocol follows the IND (Investigational New Drug) pathway, and each is written in the regulatory terminology that fits it.

The skill's README calls its architecture modular and waypoint-based. In practice this means two things. The protocol is developed in modules rather than in one piece, which keeps the work within output token limits. A workflow that has been interrupted can also continue from any step.

The output has a firm limit on its standing. Under the heading "PRELIMINARY PROTOCOL ONLY", the README states that the tool "does NOT constitute official FDA or IRB determination or approval", where IRB means institutional review board. The plugin as a whole is labelled experimental: it is under active development, provided as-is for evaluation against test or sandbox systems, not validated for clinical use and not a medical device.